**Porting guide: adapting a Safety Cases API runbook from Claude Platform to AWS or Google Cloud**

A runbook written for Claude Platform needs edits before it serves Claude Platform on AWS or Claude Models on Google Cloud (Anthropic managed). The entries below concern message reads, the Safety Cases API requests that read a flagged message.

**Rewrite the 403 entry.** On Claude Platform, the entry has you check the access token for flagged messages and any IP allowlist. For AWS or Google Cloud, replace it with an instruction to verify the setup against each "Get access" step.

**Change the user profile entry.** Claude Platform has two possible profile-related causes of a lasting 404: the message was sent with a user profile and the credential can't read such messages, or the `anthropic-user-profile-id` header doesn't match the message. On AWS or Google Cloud, the possible cause is that the message was sent with a user profile.

**Add entries about send time.** On AWS or Google Cloud, a 404 can last because the message went out before the workspace started using its safety data bucket, or before message reads became available on that platform.

**Add an entry for messages with no stored copy.** On these two platforms, reading such a message can end in a 404 error or in a response with no content. An on-call engineer who sees either result should consider a missing copy.

**Keep the logging entry unchanged.** Continue to log message IDs in your own systems. Your logs are what you investigate with when a read returns no content, and when an unreadable message has no Transcript.